A bookkeeper named Tomás asks Google Drive for details about an invoice file and finds that the reply lacks the size and last-edit date he expected. He wonders whether to just ask for everything each time.

The sparse reply is normal, because the default field set in the Google Drive API v3 is minimal. The reference in the google-drive-api skill (google-drive plugin, anthropics/claude-tag-plugins repository) advises passing `fields=` on every request, listing exactly the response fields needed. For his invoice, Tomás would name the File resource fields he wants:

```
GET https://www.googleapis.com/drive/v3/files/{fileId}?fields=id,name,size,modifiedTime
```

Asking for everything is possible with `fields=*`, but the reference limits that form to exploration and says never to use it in production loops. Tomás can try it once to see what a file offers, then put an explicit list in the job that runs over all his invoices.